An art school tutor is tired of students claiming they are "good at AI" because they can get a striking image on the first try. She wants a definition of skill with AI that she can teach and discuss.

The AI Fluency Framework, introduced in the Claude Academy course "AI Fluency for creative work", offers one. It defines AI fluency as the ability to interact with AI systems in ways that are effective, efficient, ethical and safe. It breaks that ability into four interconnected competencies: Delegation, Description, Discernment and Diligence. Together they form the Two Nested Loops, with Description and Discernment as the inner loop and Delegation and Diligence as the outer. The course examines each competency in turn, so the tutor can ask students about all four.